**No error, no advisor calls, and a new advisor that doesn't apply yet**

A Claude Code conversation can proceed with nothing visibly wrong while Claude never consults its advisor, the second model of the deprecated advisor tool. One cause is that the API refused the pairing after Claude Code attached the advisor, so the request was sent again without it. A replacement chosen at that point applies in new sessions, or in the current one once `/compact` or `/clear` has run. For example, choose the replacement with `/advisor`, then compact:

```
/advisor opus
/compact
```